A strategy lead at a building society has a list of AI ideas and a board that wants to start tomorrow. She needs to know what a comparable institution settled before it began. Capitec, the South African bank in Anthropic's customer case study on Claude, entered 2026 convinced that AI could change how its engineers spent their time, which went mostly to support and left about a day a week for product development. It chose six experiments to find out how. None could run until the bank answered a harder question: how could a bank let a model near its production systems without risking a database-driven outage? Capitec answered it by making its backbone safe for AI before it built anything with AI.